**"Reading the requests of a Messages API tool loop"**

"Reading the requests of a Messages API tool loop" is a Claude Platform example from Anthropic, listed with the examples for thinking, Claude's reasoning feature. It looks at the API traffic behind a single tool call. In this example, one tool call involves two requests to the Messages API and the two responses to them. The walkthrough follows those requests and responses field by field.